**Writing a handler for Claude's memory tool. Which operations do I need to support?**

Six. The memory tool (`memory_20250818`) on the Claude API is client-side, so your application executes each call. Every call has a `command` field plus its own parameters:

- `view` shows directory or file contents (`path`).
- `create` creates or overwrites a file (`path`, `file_text`).
- `str_replace` replaces text in a file (`path`, `old_str`, `new_str`).
- `insert` inserts text at a line number (`path`, `insert_line`, `insert_text`).
- `delete` deletes a file or directory (`path`).
- `rename` renames or moves a file (`old_path`, `new_path`).

A call looks like this:

```json
{"command": "create", "path": "/memories/notes.md", "file_text": "..."}
```

Validate every path to block directory traversal. The Claude Cookbook tutorial dated May 22, 2025 listed memory as beta.